`scope` and `source` are separate fields on a row from `GET /v1/organizations/spend_limits/effective` in the Claude Enterprise Spend Limits API, and their types can differ. In the row below, `scope` points at a user while `source` shows that the limit comes from a seat tier. The row also has `actor`, `currency`, `period` and `spend_limit_id`.

```json
{
  "scope": { "type": "user", "user_id": "user_01AbCdEfGh" },
  "actor": {
    "type": "user_actor",
    "user_id": "user_01AbCdEfGh",
    "name": "Jane Smith",
    "email_address": "jane@example.com",
    "deleted": false
  },
  "amount": "50000",
  "currency": "USD",
  "period": "monthly",
  "source": { "type": "seat_tier", "seat_tier": "enterprise_standard" },
  "spend_limit_id": "spl_01XyZaBcDeFgHiJkLmNoPq",
  "period_to_date_spend": "31402.5"
}
```